# Finding out what each person cost over a quarter

A finance analyst at a mid-sized company is asked to split last quarter's spending across the people in the organization. She needs a dollar figure for each user over a span of dates.

The Claude API reference has an endpoint for this in its beta organization analytics section. The page is titled User Cost Report, and the operation is called "Get Per-User Cost". It returns per-user cost in USD across a date range, which matches the breakdown she was asked to produce.

The call is a GET request:

```
GET /v1/organizations/analytics/user_cost_report
```

One label matters before she builds a recurring report on it. The Claude API documentation marks this endpoint as [Legacy], describing it as "[Legacy] Get per-user cost in USD across a date range."